**Q: Which scope does the federation rule need so my MCP tunnel stack can provision itself? Anything else?**

The scope is:

```
workspace:manage_tunnels
```

Programmatic access for an MCP tunnel on Claude Platform (research preview) relies on Workload Identity Federation, which lets the stack mint short-lived API tokens from your identity provider. You set it up when you create the tunnel. A federation rule carrying `workspace:manage_tunnels` is one of three requirements. You also need a registered OIDC (OpenID Connect) issuer, and you need permission to manage federation rules. Confirm all three before you create the tunnel, since that is the point at which federation gets configured.